**Q: What state do I need in memory to render a progress view for Claude Managed Agents workflow runs? Python.**

Two dictionaries are enough: open runs by ID, and phase names by run ID plus phase ID. A workflow run (beta) is one execution of an agent-written program, and its `workflow_run.created` event lists the phases.

```python
open_runs: dict[str, str] = {}
phase_names: dict[tuple[str, str], str] = {}

for event in stream:  # the session's event stream
    match event.type:
        case "workflow_run.created":
            open_runs[event.workflow_run_id] = event.name
            for phase in event.phases:
                phase_names[event.workflow_run_id, phase.id] = phase.name
        case "workflow_run.phase_started":
            phase_id = event.workflow_run_phase_id
            print(phase_names.get((event.workflow_run_id, phase_id), phase_id))
        case "workflow_run.status_ended":
            name = open_runs.pop(event.workflow_run_id, event.workflow_run_id)
            print(name, event.result.type)
```

Keep the fallback to the raw phase ID, because the API doesn't guarantee that `workflow_run_phase_id` matches an `id` in `phases`. `event.result.type` tells you how the run ended.